Four read-only tools let Claude reach the courses, lessons, tutorials, and use cases on Anthropic's learning site, where the content is in English. Searching goes through `search_academy`, showing one item through `show_content`, fetching text through `get_content`, and listing published material through `list_content`. Together they make up the tool set of the Claude Academy connector.